On-demand compaction, in beta on the Claude API as `compact-2026-09-04`, has a precondition about tool use. When the final assistant turn in the compaction request has called a tool and has not yet received its result, the API rejects the request. The order to follow is to send the tool results first and only afterward issue the call that carries `"compaction": {"type": "summarize"}`, using exactly the `messages` of a request already sent.